A developer switches her recipe planning app from Claude Sonnet 5.6 to Claude Opus 5.6. Nothing else in the request changed, yet the Claude API now answers with a 400 error.

One cause to check is data retention. Among Claude Opus 5.6, Claude Fable 5.2, Claude Sonnet 5.6, Claude Haiku 5.5, Claude Opus 5.5, Claude Sonnet 5.5 and Claude Haiku 4.5, only two require 30-day data retention: Claude Opus 5.6 and Claude Fable 5.2. When a configuration doesn't meet the model-specific data retention requirements, the Claude API returns a 400 error.

Some organizations qualify to use these two models with zero data retention (ZDR) instead, but that doesn't apply to everyone. Anyone with a ZDR arrangement, and anyone who uses a cloud platform, should check the model-specific data retention requirements before sending requests to `claude-opus-5-6` or `claude-fable-5-2`.